**Q: We use Client View in Zoom's Meeting SDK Web, and I assumed passing a user tracking ID would need a different set of fields than the Component View examples I've seen. Is that right?**

No, the fields match. According to the Meeting SDK Web reference in the partner-built Zoom plugin from Anthropic's knowledge-work-plugins GitHub repository, Client View takes `trackingId` together with the same four fields used in Component View: `sdkKey`, `signature`, `meetingNumber` and `userName`. What changes is the call that receives them. Client View uses `ZoomMtg.join({...})`, whereas Component View uses `await client.join({...})`.

```javascript
ZoomMtg.join({
  sdkKey: SDK_KEY,
  signature: signature,
  meetingNumber: meetingNumber,
  userName: 'User Name',
  trackingId: 'your-tracking-id-here'
});
```

The `trackingId` value identifies the user joining from your application across sessions.